Extended thinking is a Claude feature that automates structured reasoning, according to Anthropic's article "Best practices for prompt engineering for 2026" (November 10, 2025). When the feature is available, the article calls it generally preferable to manual chain of thought (CoT) prompting, which means asking in the prompt for step-by-step reasoning before the answer. The article does not treat the choice as either-or. It describes the two approaches as "complementary, not mutually exclusive" and notes that explicit CoT prompting can still be beneficial for complex tasks even when extended thinking is available.